**Testing the commerce-agents shopping runtime without credentials**

No API key or token is needed to test the Messages API runtime of the anthropics/commerce-agents shopping agent. Running `pytest shopping-agent/runtime-messages-api/tests` uses a scripted model supplied by `commerce_common.testing.FakeClient`. Outside the tests, the default client of `shopping_agent_runtime` takes its credentials from the environment, either a token with a base URL or the variable `ANTHROPIC_API_KEY`.